Troubleshooting guides, advanced use of pypdfium2, and JavaScript libraries like pdf-lib lie beyond the essential operations in the main guide of Anthropic's pdf skill (anthropics/skills). That guide, SKILL.md, concentrates on Python libraries and command-line tools. For each of those three further topics it names the same place for Claude to look, a file called REFERENCE.md.